production is the name of a skill in the Xsolla AI Toolkit, a plugin in the Claude marketplace on claude.com. It takes an Xsolla headless shop from sandbox to live production payments. The steps it covers include the licensing agreement, the tax interview, flipping sandbox flags and token mode, and deploying a public HTTPS storefront and webhooks.